**Subagents you never defined (Claude Agent SDK)**

Claude can spawn a subagent in an application that has no custom agents at all. This happens when it calls the Agent tool and leaves out `subagent_type`: the call falls back to the built-in agent named `general-purpose`. To turn that fallback off, set `CLAUDE_AGENT_SDK_DISABLE_BUILTIN_AGENTS=1`. From then on, an Agent tool call that names no type ends in the error shown here.

```text
subagent_type is required
```